# Decision guide: which machines should run Claude Desktop Code sessions?

An administrator who deploys Claude Desktop needs to know where Code session shell commands are sandboxed. The network sandbox comes from the `allowedEgressHosts` key and the filesystem sandbox from `allowedWorkspaceFolders`.

**What is at stake.** An unsandboxed shell command can contact hosts missing from `allowedEgressHosts`, modify files beyond `allowedWorkspaceFolders`, and read files outside the working directories.

**Is it a Mac?** The network and filesystem sandboxes apply on macOS.

**Is it a Linux device?** Sandboxing depends on the `bubblewrap` and `socat` packages, and commands run unsandboxed without them. To keep Code away from a device where the sandbox can't run, turn off Code in the configuration you deploy to it.

**Is it a Linux SSH host?** The same two packages are needed. You have the additional option of refusing sessions in which the sandbox from your policy can't start.

**Is it a Windows device?** Claude Code applies no sandbox to shell commands there, so turning off Code is again how you keep it off the device.

**Do users work in WSL with `allowedWorkspaceFolders` set?** Versions of Claude Desktop earlier than 19.28495.1 refuse all WSL sessions in that case. Also, when the folder list came from a bootstrap server or the Enterprise Admin Console, machine policy (`HKLM`) has to set `disableWslSessions` to `false`.

**Does `blockReadsOutsideWorkingDirectories` cover the gap?** Only partly. On Windows, on Linux without the packages, and where `allowedEgressHosts` contains `*` with `allowedWorkspaceFolders` unset, it confines Claude's file tools. Shell commands there have no files hidden from them, and approval is needed for only some commands.